Three jobs in a Claude Cowork design drift review map to three connectors. Reading open UI pull requests and leaving the drift report as a review comment calls for GitHub. Treating the published library as the authority on tokens and components calls for Figma. Sending a daily drift summary to the design-system channel for triage calls for Slack, the only one of the three marked optional. Each tool needs its own connector, and permissions and access stay under the user's control.